**From misconfiguration to refresh error**

Mistakes in your app's setup or request make a Linked billing token refresh (Claude Platform OAuth, beta) fail with a `4xx` while the customer's tokens stay unrevoked. Including a `scope` parameter, or removing `billing:attribution` from the app, produces `invalid_scope`. A failed client assertion, the JWT identifying your app to `auth.claude.com`, produces `invalid_client`. A missing default workspace or a removed `offline_access` scope produces `unauthorized_client`, usually with the reason in `error_description`. Correct the problem, then repeat the refresh. The `429` status and `invalid_grant` follow different rules.